**Q: How does the math-proof siege skill decide between a short and a full ending?**

After the rounds end, the siege skill runs its ledger script's gate command, where SCRIPT is that script and DIR is the run directory:

```
SCRIPT gate DIR
```

Output beginning `CONCLUDE` means the claims ledger holds the headline goal settled and certified by two separate verify queries, so the closing phase (the proof tail) is SHORT. Anything else, normally `REJECT: …`, makes it FULL. One exception applies: a line beginning `ERROR:` means the command itself was malformed, since DIR must come first as an absolute path. The command is corrected and run again before any decision. The session then records "tail: short" or "tail: full" in state.md, along with the gate's line.